**The Claude model I'm on doesn't accept `{"role": "system", ...}` entries inside `messages[]`. Am I stuck editing the system prompt and losing my cache whenever instructions change?**

You aren't stuck. The Claude API fallback for models without mid-conversation system messages is a `<system-reminder>` text block placed in the user turn. For example, the user turn could include a text block reading:

```
<system-reminder>From now on, keep replies under three sentences.</system-reminder>
```

The system prompt isn't touched, which matters because editing it mid-session invalidates the prompt cache.

Treat this as the fallback. Where a model does support them, append a `{"role": "system", ...}` message to `messages[]` instead. That route needs no beta header, and supporting models treat the message as an operator-authority instruction rather than user text.